**Do we need a maintenance window in February?**

Planning the quarter, the lone infrastructure engineer at an online board-game studio reads that signed log statements gain a second signature and wonders whether to schedule work. The studio never wrote its own verifier; a cron job runs `axt-verify`.

No work is needed for this change. The Access Transparency transparency log, a beta feature that eligible customers read through the Compliance API, adds an ML-DSA-65 signature to its checkpoints (the signed statements that commit to the log's entries) on February 5, 2027, beside the ECDSA one. `axt-verify`, the verification tool whose releases Anthropic publishes, checks the signatures from the keys built into the release being run, so the job can be left as it is. A different event does call for action: when a new key replaces the ECDSA key, the studio must upgrade `axt-verify` on that switch date.